A language school runs two kinds of online groups. Its intensive course meets a set number of times, while its conversation club simply runs until the end of the year. The school's developer needs each repeating series to stop in the right way.

The examples in the Zoom plugin's Meeting Automation guide, part of a partner-built Claude plugin in Anthropic's knowledge-work-plugins repository, show both endings inside the `recurrence` object of a recurring Zoom meeting (`type: 8`). The daily example stops after a count of occurrences, using `end_times`:

```javascript
recurrence: { type: 1, repeat_interval: 1, end_times: 90 }  // 90 occurrences
```

The weekly example stops at a date, using `end_date_time`:

```javascript
recurrence: {
  type: 2,
  repeat_interval: 1,
  weekly_days: '2,4',
  end_date_time: '2024-12-31T00:00:00Z'
}
```

A count suits the intensive course, and a closing date suits the club. Each of the guide's examples uses only one of the two fields.